Lena manages an AI workflow with a lead agent and a separate checking agent, and she is trimming steps. Does a strong lead model still need another agent to review results?

Anthropic's article "Building multi-agent systems: When and how to use them," dated January 23, 2026, noted that more capable orchestrator models, like Claude Opus 4.5, are increasingly able to evaluate subagent work directly without a separate verification step. An orchestrator is the lead agent that delegates work; a verification subagent is a dedicated agent that tests or validates it. The article said verification subagents remain valuable in three cases: when using less capable orchestrators, when verification requires specialized tools, or when a team wants to enforce explicit verification checkpoints in its workflow.

Lena's team wants a fixed checkpoint before each release, which is the third case, so she keeps the checker.